**Permission prompts in Claude Desktop on 3P SSH remote sessions**

Permission prompts in an SSH remote session appear in Claude Desktop on the user's device, even though the Claude Code engine runs on the SSH host. The engine waits on the host until the user answers. It can also keep running there while Claude Desktop is disconnected. These sessions are part of Code in Claude Desktop on third-party (3P) and require version 1.40609.0 or later.